Verbatim evidence from adversarial material, such as opposing counsel's contentions or scraped web pages, can contain strings like `=cmd|...!A1` or `+WEBSERVICE(...)` that a spreadsheet executes as formulas. The defense is an apostrophe (`'`) placed before any cell value that starts with `=`, `+`, `-`, `@`, `\t` or `\r`, applied to CSV, XLSX and Sheets output with neutralize-then-write as the default. Claude is given this instruction by `/claim-chart`, a skill in the litigation-legal plugin of Anthropic's claude-for-legal GitHub repository.